A solar-panel installer first called Claude on Amazon Bedrock on September 2, 2026. Its quoting assistant runs Claude Sonnet 5.5 and deletes old roof photos from chats. A partner firm with the same code, on Bedrock since spring 2026, says it has seen no errors.

The partner's experience does not carry over. Removing media edits earlier messages, which fails the preserved-thinking check on later `thinking` blocks. On Amazon Bedrock and Google Cloud Vertex AI, with `prefix_mismatch_behavior` unset, the 400 applies to accounts and projects that first used Claude there on or after August 31, 2026. The installer's account falls on that side of the date. Earlier accounts, such as the partner's, might or might not get the 400, so they are not exempt either.

This cutoff covers Claude Fable 5.1, Claude Opus 5.5, Claude Sonnet 5.5 and Claude Haiku 5.5.